Events are what drive execution in Claude Managed Agents (beta). The session, an agent instance within an environment, plays a different part: it acts as a state machine that tracks progress. A session's first task therefore arrives as an event, by one of two routes. The application can create the session and afterward send it a user event, such as `user.message`. Alternatively, it can place that first event in the `initial_events` array of the create request, so that a single call both creates the session and starts the work.